**My server.json has two version fields, one at the top and one under packages. It's a local server on npm. Should I number them independently?**

For a local MCP server published to the MCP Registry (in preview), the recommended practice is to keep them aligned. The top-level `version` is the server version, and the one inside the `packages` entry is the version of the underlying package; matching them prevents confusion. With your npm package at `1.2.3`, the server should be `1.2.3` too:

```json
{
  "version": "1.2.3",
  "packages": [
    {
      "registryType": "npm",
      "identifier": "@my-username/my-server",
      "version": "1.2.3",
      "transport": {
        "type": "stdio"
      }
    }
  ]
}
```